`https://claude.ai/admin-settings/api-access` is claude.ai's API settings page (**API** under **Organization settings**). Deleting an Enterprise Admin API key in its **Keys** section stops that key, and a key not listed there is deleted at `https://admin.claude.com/api-keys`. Deletion matters because the beta Admin API member sign-out for Claude Enterprise, `POST /v1/organizations/users/{user_id}/sign_out`, leaves API keys working, including Admin API keys that the signed-out person created. A `write:members` key likewise survives its creator's change of role or departure from the organization.